**Briefing: "The Prompting Playbook" at Code with Claude**

"The Prompting Playbook" is a session from Code with Claude, an event run by Anthropic. Its listing on claude.com sums up the subject in one line: "How to apply core prompting principles to agentic systems that plan, act, and adapt."

Two terms in that line set the scope. Prompting is the writing of the instructions and context that a language model receives. An agentic system, as the listing characterizes it, is one that does three things:

1. It plans.
2. It acts.
3. It adapts.

The session joins these two subjects. It starts from the core principles of prompting and deals with how to put them to use when the system being prompted is an agentic one. The description is framed as a matter of application, since it opens with the words "How to apply."

The session was recorded. Its page, at https://claude.com/code-with-claude/session/ldn-the-prompting-playbook, carries a "Watch recording" option for viewing it.